Claude Mythos 5.1 (`claude-mythos-5-1`) carries a verification requirement. It is available only to organizations that have been verified through one of Anthropic's verification programs, and the Cyber Verification Program is one example of such a program. To request access, an organization applies to the program that covers its use case. The model's status, Active (verification required), reflects this condition.